A developer at an event-planning company is adding a "remove this file" button to an internal admin panel. The button should sit beside each file shown in a chat, including the seating charts that Claude generated.

For some of those files the button cannot work. In the Claude Compliance API, a chat message's `generated_files` array holds IDs in two forms, `claude_file_...` and `claude_gen_file_...`. A generated file whose ID starts with `claude_gen_file_` cannot be deleted on its own. The file endpoints, `/v1/compliance/apps/chats/files/*`, reject that form with a 400 `invalid_request_error` whose message begins `Invalid claude_file_id format`.

The panel should check the ID prefix and hide the single-file delete action for `claude_gen_file_...` entries. It can still show or download them, because the generated-file endpoints, `/v1/compliance/apps/chats/generated-files/*`, accept every ID in `generated_files` for content and metadata.